After a merger, a property-management firm has one engineering group on AWS, another on Google Cloud, and a third that uses Microsoft Foundry. All three want the same model to sort tenant maintenance requests.

Claude Haiku 5.5 is available on seven platforms, so no group has to move. The model ID depends on the platform:

| Platform | Model ID |
| :---- | :---- |
| Claude API | `claude-haiku-5-5` |
| Amazon Bedrock | `anthropic.claude-haiku-5-5` |
| Amazon Bedrock (bedrock-runtime) | `global.anthropic.claude-haiku-5-5` |
| Claude Models on Google Cloud (Google managed) | `claude-haiku-5-5` |
| Microsoft Foundry | `claude-haiku-5-5` |
| Claude Platform on AWS | `claude-haiku-5-5` |
| Claude Models on Google Cloud (Anthropic managed) | `claude-haiku-5-5` |

Only the two Amazon Bedrock entries carry a prefix, so the shared configuration should store the ID per platform.